When a wallet in TRES Finance shows a balance for an asset but no cost basis, the user needs a hint about why. Such rows are therefore set apart from the costed assets and given four items: Asset, Wallet, Holdings and a likely-cause note (spam token, NFT, missing fiat, etc.). The typical reasons are that fiat prices are missing, that there are no transactions, or that the asset is unverified/spam. Both the explanation and the listing format come from the tres-cost-basis skill of the TRES Finance plugin for Claude Code.